**Q: After we deployed the Claude Office add-in with our company's settings, the Back button that led to Claude.ai sign-in vanished. I'm guessing that's intended and not a bug?**

That's intended. As soon as any enterprise config key is present in the Claude Office add-in's configuration, users land on the enterprise connection screen and the **Back** button to Claude.ai sign-in is hidden. The key that governs this is `allow_1p`, and its default is `allow_1p=0`. If you want users to keep the **Back** button, add this key when generating the manifest with the claude-for-msft-365-install plugin:

```bash
allow_1p=1
```